**Q: Wouldn't bigger numbers make a math check more revealing? I figured `k12-check-for-understanding` would push the values up a little to see who really gets it.**

It doesn't. Anthropic's skill tells Claude to keep number values in the range that the standard and the grade expect, and it gives a reason on each side of that range. Above it, "a conceptual check becomes an arithmetic obstacle course", so the item ends up testing calculation rather than the idea. Below it, "a student can just count" and reach the answer that way. The skill looks for revealing items through other means, such as wrong answer choices tied to named errors and prompts that ask students to explain their reasoning.